An organization that authenticates with Microsoft Entra ID can reach Claude on Microsoft Foundry from Ruby by passing `azure_ad_token_provider:` alongside `resource:`. One that holds an API key passes `api_key:` with `resource:` instead, or sets `ANTHROPIC_FOUNDRY_RESOURCE` and `ANTHROPIC_FOUNDRY_API_KEY` in the environment. In each case the class is part of the main `anthropic` gem of the Anthropic Ruby SDK, and its name is `Anthropic::FoundryClient`.

```ruby
foundry = Anthropic::FoundryClient.new(resource: "example-resource", api_key: "example-key")
```